A default read of an Anthropic workspace's rate limits through Terraform shows only overrides: each item's `limits` list covers just the limiter types with a workspace-level override. Values inherited from the organization are left out. To add them, along with groups the workspace does not override at all, set `include_inherited` to `true` on the `anthropic_workspace_rate_limits` data source. The `source` attribute then tells inherited values apart from overrides.

```hcl
data "anthropic_workspace_rate_limits" "all_limits" {
  workspace_id      = "<workspace ID>"
  include_inherited = true
}
```